# Troubleshooting Walkthrough: Zoom Error 4711

**Symptom.** A call to the Zoom API fails with error 4711, a scope mismatch reported as insufficient scope. The OAuth skill of the partner-built Zoom plugin, in Anthropic's knowledge-work-plugins GitHub repository, illustrates it this way:

```javascript
// Token has: meeting:read
// API requires: meeting:write
await axios.post('https://api.zoom.us/v2/users/me/meetings', {...}, {
  headers: { Authorization: `Bearer ${token}` }
});
// Error 4711: Insufficient scope
```

**Cause.** A scope is a permission attached to a Zoom OAuth token. The error appears when the token's scopes do not include the one the endpoint requires. Above, the token carries `meeting:read` while the POST needs `meeting:write`.

**Fix for S2S OAuth and Chatbot apps.** These apps have their scopes configured in Zoom Marketplace at marketplace.zoom.us, so the missing scope is added there. Open the app, choose the "Scopes" tab, select the needed scope (Classic or Granular) and click "Continue". The token includes every scope configured for the app.

**Fix for User OAuth and Device Flow.** These flows ask for scopes during authorization, so the missing one is requested in the authorization URL, `https://zoom.us/oauth/authorize`. That URL carries `response_type=code`, `client_id`, `redirect_uri` and a `scope` parameter whose values are separated by spaces, such as `meeting:read user:read recording:read`. For the failing call above, `meeting:write` belongs in that list.

**Last step.** Re-authorize the user so that the new scopes are granted. In User OAuth and Device Flow, the user is shown a consent screen that lists what the app wants to do, one line per scope, and chooses between the Deny and Authorize buttons.